# Briefing: the WP Repo Standard plugin

WP Repo Standard is a plugin listed in the Claude marketplace for people who work on WordPress plugins and themes. It is built around wordpress-plugin-boilerplate, which serves both as the starting point for new plugins and as the standard that existing repositories are brought up to.

**What it is for.** The listing names three jobs, each with its own slash command:

- `/wp-repo-standard:new` starts a WordPress plugin from wordpress-plugin-boilerplate.
- `/wp-repo-standard:adopt` brings an existing WordPress plugin or theme repo up to the boilerplate's standard.
- `/wp-repo-standard:submit` gets a plugin through WordPress.org review.

**What it provides.** According to the listing, WP Repo Standard offers five things: automatic versioned releases, a deploy switch, linked issues, a protected main branch and WordPress skills for Claude.

**What is included.** The plugin has four components, which is one more than the three headline jobs suggest. They are adopt, assets, new and submit. Three of them match the commands above.

The fourth component, assets, handles pictures. It makes or refreshes the directory images that a WordPress plugin keeps in `.wordpress-org/`: the icon, the banner and the screenshots that match the captions in `readme.txt`. The listing says these images are produced from a local site and headless Chrome, meaning the Chrome browser run without a visible window.